Noor runs developer onboarding, and new hires keep overlooking a Claude Code plugin because its author gave it a cryptic title and blurb. She doesn't own the plugin, but she edits the team's `marketplace.json`, the plugin catalog.

The entry's display fields solve this. Both the entry and the plugin's `plugin.json` can set `displayName`, `description`, `author`, `homepage`, `repository`, `license`, and `keywords`, which users see in listings and details before and after install. A value on the entry is shown even when `plugin.json` differs.

```json
{
  "name": "fmt-x",
  "source": "./plugins/fmt-x",
  "displayName": "Team Formatter",
  "description": "Formats code in our house style"
}
```

Fields she leaves unset show the `plugin.json` value. Before install, Claude Code can read that file only for relative-path sources like this one.